Priya wants a request built with the Anthropic C# SDK to include a setting only sometimes. She assigns it with a one-line conditional, then sees an explicit empty value in the outgoing JSON where she expected nothing at all.

According to the CLAUDE.md contributor guide in anthropics/anthropic-sdk-csharp, `Prop = cond ? value : null` is harmless on most optional properties, since the `null` assignment is ignored. It is a trap on properties the OpenAPI spec marks nullable, such as `ContextManagement`, `CacheControl` and `Container`. For those, the `null` is sent as `"prop": null`, which the API may treat differently from an omitted property.

Request models are immutable, so she should build the request once and use `with` for conditional additions, where `Prop` stands for her property:

```csharp
if (cond)
{
    request = request with { Prop = value };
}
```